# What removal means: service accounts and workspace membership

In the Claude API's beta organization endpoints, a service account is removed from a workspace with Delete Service Account Workspace Member, called as `DELETE /v1/organizations/workspaces/{workspace_id}/service_accounts/{service_account_id}` with an `org:admin` OAuth access token. The effect of the call depends on the state of the membership and of the workspace.

The operation is idempotent, meaning that repeating it gives the same result as sending it once. If the membership was already removed, the endpoint still answers 200. A caller that lost the first response can send the same request again without treating a missing membership as a failure.

The default workspace has its own rules, because a membership there can be of two kinds. An *explicit* membership is recorded as a row. The *implicit* membership has the role `workspace_user` and applies when no explicit row is present. A DELETE aimed at the implicit membership returns 200 but changes nothing, and the membership persists. A DELETE aimed at an explicit default-workspace row removes that row, and the service account reverts to the implicit `workspace_user` membership. In both cases the service account remains a member of the default workspace afterward.

A 200 from this endpoint therefore covers four situations: a membership that was just removed, one that had been removed earlier, an implicit default-workspace membership left untouched, and an explicit default-workspace row replaced by the implicit membership. The status code alone is not proof that access to the default workspace ended.

Archived workspaces fall outside this pattern. When the workspace named in the path is archived, the endpoint returns HTTP 400.